**The `claude-desktop` stream**

`claude-desktop` is the `service.name` under which Claude Desktop on third-party (3P) exports the desktop application's own events to your OpenTelemetry collector. Its events include:

- `desktop_ssh_sandbox_check_failed`
- `desktop_ssh_policy_check_failed`
- `desktop_local_policy_check_failed`
- `builtin_m365_call`
- `custom3p_token_limit_reached` (Claude Desktop 20.12914.0 or later)
- `lam_vm_edr_extension_install_completed`
- `lam_vm_edr_extension_install_failed`

The configuration key `otlpDesktopLogLevel` sets the log level of this stream, and the value `off` stops all of the application's own events.